Retiring old storage is a usual last step of a migration, but it's the step to skip when a self-hosted Claude Managed Agents server gets a new place for files. Existing files don't move: each one remains in the first store that held it. The earlier file store of the preview Files API, whether a bucket or a directory, therefore has to be kept. The server can still read an earlier bucket that it has access to, while files in an earlier directory return a `500` error until the operator changes back.